**Worked example: two gifts with Gift Finder by Supraise**

Suppose that Dana has two people to buy for: a colleague who is retiring, and her father, whom she would like to surprise more than once. She turns to Gift Finder by Supraise, a gift-finding plugin listed in the Claude marketplace. The steps below follow what the plugin's listing describes.

*The colleague.* Dana starts by describing the person: a retiring colleague who gardens. She also states how much she wants to spend, because the budget is the second thing that the listing tells users to describe. What she gets, by the listing's account, is real products from major retailers. A retirement happens one time, so of the two sending options she picks the one that sends the gift once.

*The father.* The opening step is the same, since the plugin is presented as a way to find the right gift "for anyone". Dana describes her father and gives a budget for him. Here the other sending option fits better, and she sets up a recurring surprise.

*Paying.* In both cases the review and the payment are Dana's to carry out, and the place for them is Supraise. The listing, found at claude.com/marketplace/plugins/gift-finder-by-supraise, puts it this way: "You review and pay on Supraise."

The two gifts differ in the person described, the budget given and the choice between one send and a recurring one.